**Q: Who owns and manages the KMS key on an EFS storage bucket, us or Anthropic? And does it rotate?**

Your account administers it, and rotation is on. The setup file for customer-owned storage in Enterprise Frontier Safeguards (EFS, beta) creates a single-region KMS key in the same AWS account and region as the Amazon S3 bucket. Its key policy names neither Anthropic nor the IAM roles that Anthropic assumes.

The bucket uses this key for default encryption, referring to it by key ARN, with S3 Bucket Key turned on, so it encrypts what Anthropic writes there. Don't confuse it with the customer-managed key that you attach to a workspace. That one is a separate key.